`MFG_RFQ_STALE_DAYS` is the first place the `customer-inquiry-intake` skill of the Claude for Manufacturing plugin looks for its staleness interval, the time with no customer reply after which an inquiry is surfaced as stale. If that is not set, the skill uses the plant profile's "RFQ stale after" line. Failing both, the interval is 5 business days, which must be "stated as the default, not plant-set". Some interval always applies, since an unconfigured plant whose inquiries never go stale is, in the skill's words, "the unbid book this rule exists to prevent".